A contractor preparing laptops for a veterinary group has entered the Entra ID tenant and client IDs for Microsoft Foundry and left the sign-in method blank. Before the pilot, she wants to tell staff what they will see and check that the app registration is ready.

Leaving `inferenceFoundryAuthFlow` unset in Claude Desktop on 3P (Claude Desktop with a third-party inference provider) gives the same result as setting it to `device-code`, the default. The app shows a short code, and the user enters it at microsoft.com/devicelogin and approves access. The app opens the Microsoft sign-in page in the default browser for this.

One setting in Entra ID is mandatory for this flow: the app registration must have **Allow public client flows** enabled. She should confirm that switch before the pilot. The laptops themselves need no per-device preparation for device-code sign-in.